**A counter that lists uploads without downloading them**

The lobby screen of a 3D-printing shop shows a running tally of spec sheets uploaded for Claude to work with. It only has to enumerate uploads, yet the developer gave it broad read-only access and later saw that it could pull down whole documents.

This is how the Files actions on Claude Platform on AWS are defined. `GetFile` covers a file's metadata and also its content, so a read-only principal (IAM identity) can download the bytes.

| IAM action | Routes |
| --- | --- |
| `ListFiles` | `GET /v1/files` |
| `GetFile` | `GET /v1/files/{id}`, `GET /v1/files/{id}/content` |
| `CreateFile` | `POST /v1/files` |
| `DeleteFile` | `DELETE /v1/files/{id}` |

For the tally, `aws-external-anthropic:ListFiles` alone is enough. The upload form needs `CreateFile`, and the cleanup job needs `DeleteFile`. Granting `GetFile` for single-file metadata always brings the download route with it.